**Switching authorization servers without re-registering MCP clients**

When the operator of a Model Context Protocol (MCP) server moves to a different authorization server, some clients need no new registration. Their client ID is a hosted HTTPS URL that works with any authorization server supporting the mechanism, which is the Client ID Metadata Document (CIMD). An authorization server picked for MCP should offer CIMD. Support shows in its metadata as `"client_id_metadata_document_supported": true`. Depending on the product, CIMD may need to be turned on first, or the accepted client domains may need to be listed.